Having told the Claude Console to recognize identity tokens from GitHub Actions, Marisol, the admin of her game studio's Anthropic organization, now needs to say which account the workflow acts as and which repository is allowed to use it.

These are the second and third steps of Workload Identity Federation setup for Claude Code Action, and they follow registration of the GitHub Actions issuer. First she creates a service account under Settings → Service accounts, adds it to the workspace it should act in, and notes its ID, which has the form `svac_...`.

Next she creates a federation rule that targets that service account and matches her repository's OIDC claims, the fields carried in GitHub's token. One example match is a subject prefix of this form:

```
repo:your-org/your-repo:
```

She notes the rule ID, shaped `fdrl_...`. Both IDs later go into the workflow's inputs.